**Async tools in a batch job?**

*Batch processing is already asynchronous, so I assumed async tools would fit right in. We're planning overnight agent runs on the Claude API where the tools take minutes. Good match?*

They don't combine. Async tools, the Messages API feature where you answer a slow call with a `tool_result` of `status: "running"` and send the final result later, aren't available with batch processing. They also aren't available with compaction on demand, so check whether your long-running agent relies on that. To use async tools, write your own loop that calls the Messages API directly, runs the work, tracks the running calls and sends each result when it's ready.